**Where the reminder goes after tool results**

So that a reminder is not mixed in with tool output, give it a message of its own. In an agent loop using Claude's advisor tool (beta), where an executor model may consult a stronger advisor, append the assistant turn first, next a user message carrying the `tool_result` blocks, and last:

```python
{"role": "user", "content": NUDGE_TEXT}
```

`NUDGE_TEXT` is your reminder string. Back-to-back user messages are valid, and they behaved like a sibling block when Anthropic tested Claude Haiku 4.5 and Sonnet executors. This is the recommended placement for the mid-conversation nudge.